**Q: Five of us each pay for Claude Pro. Can one person push a skill out to the rest?**

Not on Pro. On Free, Pro, Max, and Ultra plans, each person uploads skills to their own account.

Distributing skills within Claude is a feature of Team and Enterprise plans, which offer three routes:

- **Provisioning:** organization owners provision skills for all users through organization settings.
- **Sharing:** individuals share skills with colleagues, if an owner has enabled sharing.
- **Publishing:** individuals publish skills to the organization, if an owner has turned on publishing.

On your current plans, each of the five would upload the skill separately.